**Q: I'm putting together a setup checklist before my team sends its first `user.define_outcome` event. How many beta headers belong on it?**

One: `managed-agents-2026-04-01`. It is the only beta header listed as required for outcomes in Claude Managed Agents, the feature in which an agent revises its work until a grader confirms that your rubric is satisfied. Note on the checklist that outcomes are in beta on every model. The same header value shows up again when you collect the results, because filtering the Files API list by `scope_id` requires it. In the Python SDK you pass it explicitly:

```python
files = client.beta.files.list(scope_id=session.id, betas=["managed-agents-2026-04-01"])
```

Here `session.id` is the ID of the session that produced the files.